**Offering a grace period after a customer's link ends**

You might want a customer to keep using your product for a few days after their billing connection ends. Linked billing in the Claude Platform OAuth beta allows this, as long as you accept the cost yourself. The customer's user profile survives the unlink and simply changes to **Unlinked** in the Console. New requests can no longer be charged to the customer, so to pay for them from your own organization, send them with `bill_to: "self"`.